A data-cleaning agent needs Claude to hear "report row counts" following tool output, without stale copies adding input tokens and without disturbing the cached prefix. On the Claude API the answer is to append and never remove. Each fresh copy goes after the latest `tool_result` message and is shown for a single turn, while earlier ones stay in the prefix at no input-token cost. If the model is Claude Sonnet 5.5, skip the every-result cadence, because it can ignore the reminder. The mechanism is a `role: "system"` message with `clear_at: "next_user_message"`, enabled by beta `mid-conversation-system-clear-at-2026-08-21`.